A portfolio manager asks her firm's analyst how a payments company stacks up against its rivals and whether it is winning or losing ground. The analyst turns to the Competitive Landscape part of the initiating-coverage skill's report template, in Anthropic's anthropics/financial-services GitHub repository. It calls for a competitive positioning matrix, a 2x2 chart placing the company and its competitors on key dimensions, and a table comparing the company with four competitors on five measures:

```
Metric              [Company]  Comp A   Comp B   Comp C   Comp D
Revenue ($B)        [X]        [X]      [X]      [X]      [X]
Growth %            X%         X%       X%       X%       X%
Market Share        X%         X%       X%       X%       X%
Gross Margin        X%         X%       X%       X%       X%
Key Differentiator  [X]        [X]      [X]      [X]      [X]
```

A narrative of 2-3 paragraphs then analyzes competitive strengths and weaknesses, market positioning, share gains or losses, and competitive moats, meaning advantages that protect a company from rivals.